Client-side fallback (beta) is Claude SDK middleware that resends a refused request to the next model in a list. It suits three situations. In the first, the developer calls Claude through the SDK and the API can't retry for their model or platform. In the second, they want a single setting to cover every request that a client sends. In the third, they want to pick the fallback models and keep each conversation on whichever model answered.